**How do I tell which day a row from Claude's activity summaries belongs to? I see two timestamps.**

Read the day from `starting_at`. Every entry returned by the Claude API's Get Activity Summaries endpoint (`GET /v1/organizations/analytics/summaries`) states its aggregation period with two fields. `starting_at` opens the period and is inclusive, while `ending_at` closes it and is exclusive. Both are RFC 3339 timestamps set to midnight UTC.

```json
{
  "starting_at": "2026-01-15T00:00:00Z",
  "ending_at": "2026-01-16T00:00:00Z"
}
```

This excerpt describes January 15, 2026 in UTC and includes none of January 16. Calling the endpoint takes a Claude Enterprise organization and an API key with the `read:analytics` scope.